**I believe the save-to-file behavior for oversized results in Claude Managed Agents covers only the built-in tools, at a 100k-token cutoff. Correct?**

Both details are off. As released on May 19, 2026, the behavior applied to `agent_toolset` tools and to MCP tools alike. The cutoff was 100k characters, which is about 25k tokens, not 100k tokens.

An output above that size was automatically spilled to a file in the sandbox. In its place, the model received a truncated preview along with the file path, and it could read the full content from that file. A 150k-character result from an MCP tool, for example, would have exceeded the threshold and reached the model as a preview plus a path.